Parsing, extracting, classifying and splitting documents from chat are the four operations that one Claude marketplace listing promises in its opening line. The goal behind them is summed up in the plugin's tagline, "Turn documents into structured data." That plugin is Extend, and the description of these abilities is the claim made in its own marketplace entry.